# Problem set with solutions: no-thinking requests on Amazon Bedrock

Each problem concerns the Messages API setting `thinking.type`, which can make Claude respond with no reasoning first.

**Problem 1.** A team on Amazon Bedrock shortlists Claude Opus 4.5, Claude Opus 4.7 and Claude Sonnet 4.6. Which can turn off thinking there?

*Solution.* Only Claude Opus 4.7. Amazon Bedrock lists Opus 4.8, Opus 4.7, Sonnet 5, Haiku 4.5, Opus 5, Haiku 5.5 and Sonnet 5.5. Opus 4.6, Opus 4.5 and Sonnet 4.6 are absent, although Amazon Bedrock (bedrock-runtime) lists them.

**Problem 2.** The team swaps Claude Opus 5 for Claude Sonnet 5.5 and keeps `thinking={"type": "disabled"}`. What must change?

*Solution.* The value. Sonnet 5.5 takes `between_tools`, whereas `disabled` is the value for Opus 5 and Haiku 5.5. The effort ceiling is the same for all three: `high` or lower.

**Problem 3.** A conversation on one of those three models starts above `high` effort. Can it lower effort on turn four and then turn thinking off?

*Solution.* No. On models that limit thinking off to `high` effort or lower, effort can't change partway through a conversation. The Thinking configuration page names these models under "Thinking types by model".

**Problem 4.** Using the Python SDK and the Models API, print whether Claude Haiku 5.5 accepts each value.

*Solution.*

```python
model = anthropic.Anthropic().models.retrieve("claude-haiku-5-5")

if model.capabilities:
    types = model.capabilities.thinking.types
    print("disabled:", types.disabled.supported)
    print("between_tools:", types.between_tools.supported)
```

The `if model.capabilities:` guard comes before any read of the two `supported` flags.